When you reconcile spend on a self-hosted Claude Managed Agents deployment and look for the cost of session reviews, expect it among the charges for model calls. A risk detection review works by calling Claude Haiku 5.5, and the server routes that call through the same party that then invoices it. That party is the server's inference provider.